Viktor is designing the database table that will record every agent conversation his booking app starts. He needs to know what comes back from the call and which value to use as a key.

A successful Create Session request in Claude Managed Agents (beta, `POST /v1/sessions`) answers with HTTP 200 and a session object. Its `type` is `"session"`, and its `id` has the prefix `sesn_`. An excerpt:

```json
{
  "id": "sesn_011CZkZAtmR3yMPDzynEDxu7",
  "type": "session",
  "status": "idle",
  "title": "Order #1234 inquiry",
  "budget": null
}
```

The object also includes `agent`, `environment_id`, `resources`, `outcome_evaluations`, `async_tools`, `metadata`, `stats`, `usage`, `vault_ids` and `deployment_id`. A `status` of `"idle"` means that the agent is waiting for input, and sessions start in that state. A null `budget` means that no spend ceiling is set. Viktor keys his table on `id`.